**Q: We keep lots of Claude Agent SDK for TypeScript sessions open and mostly idle. Do they hang on to every big tool result in memory the whole time?**

From version 0.3.329, they usually release part of it. That release improved the memory use of idle SDK sessions: after 30 seconds idle, large tool result data that no model request reads is released.

Two limits apply. The release covers only large tool result data that no model request reads. It also doesn't happen while Remote Control is on, so sessions with Remote Control enabled don't get this saving. If idle memory matters to you, run 0.3.329 or newer and check whether Remote Control is on.